**Q: We've tuned a Claude plugin for our finance department. Can it be rolled out centrally, to that department only?**

Hand it to your admin. An admin can add a customized Claude plugin (a package of skills and connectors for a role) for your organization. On Enterprise plans, the admin can also give it to one group, so everyone in that department gets the same pre-configured version. The department-only rollout you describe therefore depends on being on an Enterprise plan.

One consequence to tell your colleagues about: users can't edit a plugin that their organization manages. If central rollout isn't what you need, you can instead send the `.plugin` file to teammates or host the plugin folder in a GitHub repo set up as a marketplace.